**Headers of Unpause Deployment**

Unpause Deployment (`POST /v1/deployments/{deployment_id}/unpause`), the beta Claude API endpoint that unpauses a Managed Agents deployment, lists three headers, each marked optional:

- `anthropic-version`, a string
- `anthropic-beta`, an array of `AnthropicBeta` values
- `anthropic-workspace-id`, a string

Anthropic's example requests set the first two of these as follows:

```
anthropic-version: 2026-10-21
anthropic-beta: managed-agents-2026-04-01
```